**Fixing `Couldn't save your login` by platform**

`Couldn't save your login` is the Claude Code error for a claude.ai sign-in that couldn't be written to the credential store. The fix depends on your operating system:

- On macOS, unlock the login keychain, then run `/login` again.
- On other platforms, run `/login` again.

The order matters on a Mac, because a locked login keychain can be what prevented the save.